# The record a Binder Gauntlet run leaves behind

A run of the binder-gauntlet skill, from Anthropic's anthropics/life-sciences repository, produces a panel of de novo miniprotein binder designs and writes it into the working folder. Four of the outputs describe the designs themselves and how they were made.

The table of designs is `designs.csv`. Each row is one design, and the columns are `id, sequence, length, generator, site`, followed by one `<predictor>_interface_confidence` column for every structure predictor used, then `pose_agreement`, `cluster` and `notes`. The `pose_agreement` figure is a DockQ value comparing the design model with each predictor's refold of the complex, or the mean of those values.

The coordinates are in `models/`, which holds a single PDB or mmCIF file for each design. A file shows the designed complex in the state in which it left the pipeline, with the binder and the target in separate chains. The Binder Gauntlet guide is explicit that these are design models: they are neither later predictions nor experimental structures.

The written account is `report.md`. It gives the chosen site and the reasoning for it, the tools and settings used, and the counts of candidates generated, screened and kept at each stage. It also records where the gauntlet's checks changed a decision, how the final panel was selected, what the numbers are and what they measure, and which items should be verified by hand.

The execution trail is `jobs/`. Every script that Claude wrote for a GPU step is stored there with its log, and on Kubernetes the manifest it applied is stored too. These files and the session transcript together record what ran, and the guide instructs users to keep them with the outputs.